**An Enterprise Grid row marked Not connected**

When a Slack workspace already paired with Claude Tag is part of a Grid that the organization hasn't paired, the **Connected workspaces** list on the **Slack** page includes an **Enterprise Grid** row showing **Not connected**. Clicking **Connect** there brings up the dialog that **Connect new** also opens. An organization still in setup uses the setup page's **Paste the pairing code** field instead. What gets pasted to pair the Grid in any of these places is the code beginning `enterprise_`, from Claude's reply to `@Claude connect`.